A hiking app plans a very long trail-planning handbook, written by Claude in one response from a Python script. The developer's existing bulk script calls `client.messages.batches.create`, and he needs to know what changes.

Extended output, a beta feature available only on the Message Batches API, lifts a request's `max_tokens` cap from 128,000 to 300,000. In the Python SDK it goes through the beta namespace. The call becomes `client.beta.messages.batches.create`, the header is passed in `betas`, and both types are imported from `anthropic.types.beta` modules:

```python
from anthropic.types.beta.message_create_params import MessageCreateParamsNonStreaming
from anthropic.types.beta.messages.batch_create_params import Request

client = anthropic.Anthropic()

message_batch = client.beta.messages.batches.create(
    betas=["output-300k-2026-03-24"],
    requests=[
        Request(
            custom_id="trail-handbook",
            params=MessageCreateParamsNonStreaming(
                model="claude-opus-5-5",
                max_tokens=300_000,
                messages=[
                    {
                        "role": "user",
                        "content": "Write a comprehensive handbook on planning multi-day hikes.",
                    }
                ],
            ),
        ),
    ],
)
```

Each `Request` wraps a `MessageCreateParamsNonStreaming`. The script uses Claude Opus 5.5; on Claude Opus 5.6 and Claude Sonnet 5.6, asking for more than 128,000 output tokens fails even with the header.